**I'm calling `POST /v1/oauth/token` by hand for Claude's Workload Identity Federation and getting a 400. The Console's authentication history shows nothing at all. Is the logging broken?**

The logging is working as designed. A `400 invalid_request_error` is rejected before Anthropic confirms which organization the federation rule belongs to, so no history entry gets written. Read the response message instead, because it names the problem directly.

Three things produce this 400:

- `federation_rule_id` is malformed. It should be a tagged `fdrl_...` ID.
- A required body field is missing. The required ones are `grant_type`, `assertion`, `federation_rule_id`, and `organization_id`.
- `workspace_id` was sent but is neither a well-formed `wrkspc_...` ID nor the literal `default`. The message states the expected format.